Plugin authors for a note-taking app have asked to add their own fields to the app's Claude requests, and the lead developer considers forwarding whatever dictionary a plugin supplies. The Anthropic Python SDK does have request options for explicitly sending an extra parameter: `extra_query`, `extra_body`, and `extra_headers`. Forwarding unknown plugin data through them is the wrong use.

A value sent through an `extra_` option overrides a documented parameter that has the same name. A plugin could thus replace a setting that the app chose for itself. For security reasons, these options should carry only trusted input data, such as a value written in the app's own code:

```python
from anthropic import Anthropic

client = Anthropic()

message = client.messages.create(
    max_tokens=1024,
    messages=[{"role": "user", "content": "Tidy up my meeting notes."}],
    model="claude-opus-5-6",
    extra_body={"my_param": True},
)
```

The name `my_param` is a placeholder for the undocumented parameter being sent.